**Claude models listed for background compaction everywhere**

Claude Opus 5.5, Claude Opus 5, Claude Opus 4.8, Claude Sonnet 5.5, Claude Sonnet 5 and Claude Haiku 5.5 appear on every platform's list for background compaction. That Messages API beta (`compact-2026-09-04`) obtains a summary while the conversation continues on its full history. The platforms are the Claude API, Amazon Bedrock, Amazon Bedrock (bedrock-runtime) via InvokeModel with the beta in the request body, Claude Platform on AWS, Claude Models on Google Cloud (Google managed), Microsoft Foundry (hosted on Anthropic) and Microsoft Foundry (hosted on Azure).